**`client.Skills.Versions.List` in the Anthropic Go SDK**

`client.Skills.Versions.List` lists the versions that belong to one skill. In the Anthropic Go SDK (anthropic-sdk-go) it accepts a context, a `skillID` string and an `anthropic.SkillVersionListParams` value, and it issues GET /v1/skills/{skill_id}/versions. The result is paginated: the first return value has the type `*pagination.PageCursor[anthropic.SkillVersion]`, and the second is an `error`.

```go
// ctx is a context.Context, skillID is a string,
// params is an anthropic.SkillVersionListParams
page, err := client.Skills.Versions.List(ctx, skillID, params)
```